`<your-key-name>`, the value passed to `--name` in `az keyvault key create`, has to be unique within the vault when you create an Azure Key Vault key for Claude's customer-managed encryption keys (CMEK). Choose a name that no other key in that vault uses. If the name is already taken, the command adds a new version to the existing key.